**I maintain two Claude-powered apps. One has an eval suite, the other has nothing. Can both follow the same cost-cutting plan?**

No, the presence of an eval decides the procedure. For the app that has one, run an eval-driven search: its goal is lower cost at equal-or-better quality, with the eval supplying the quality measurement.

The app with no eval should follow the no-eval checklist, in this order:

1. Caching
2. Input trim
3. Agent-loop hygiene
4. Output
5. Batch
6. Effort
7. Model, last

The eval-driven search assumes there is something to measure quality against, so it does not suit the second app as it stands.